`otlp`, `console`, and `none` are the values of `OTEL_LOGS_EXPORTER` with which a self-hosted Claude Managed Agents 0.20.0 server will start; anything else stops it from starting. Release 0.18.0 ignores the variable, but 0.20.0 acts on it. Choosing `otlp` sends the server log to your OpenTelemetry collector, and lines in that log can identify people. Unset the variable unless exporting the server log is what you want.